The `ant auth logout` command in Claude's `ant` CLI has three forms, each acting on profiles (stored sign-ins):

```bash
ant auth logout
ant auth logout --profile admin
ant auth logout --all
```

With no flag, it removes the stored credentials of the active profile. With `--profile` and a name such as `admin`, it revokes that profile's tokens on the server and deletes its credential. With `--all`, it revokes the tokens on the server and removes every profile and credential, along with their organization and workspace settings.